Every page of a PDF sent to Claude is handled as an image, which is why lowering the resolution of embedded images (downsampling) can help with a large file. Sending the document in sections is the other thing to try. Both measures address a request that fails while its page count is still below the limit, something that can happen to large PDFs even when they were uploaded through the Files API.